**Timeline: one afternoon with Claude Tag read-only mode switched off**

A Claude Enterprise organization runs Claude Tag from a pipeline, a Terraform configuration that calls the beta Claude Tag API. People had repeatedly reversed the pipeline's settings, so an owner enabled read-only mode, the organization setting under which claude.ai and Slack refuse most manual changes. This is how one afternoon went.

**13:00.** The pipeline has Claude off in the hiring channel. Tomás tries to turn Claude on in claude.ai, and claude.ai refuses.

**14:00.** An old Slack workspace must be disconnected. The mode refuses that change in claude.ai, and the API has no endpoint for it, so Mei, an organization owner, turns the mode off.

**14:10.** Mei disconnects the workspace and is pulled into a meeting.

**14:30.** Tomás tries again. The mode refuses nothing while it is off, so Claude is now on in the hiring channel.

**15:15.** Mei turns the mode back on. Tomás's change still stands, because a change made while the mode was off lasts until the pipeline sets the value again.

**16:00.** The pipeline runs and turns Claude off in the channel.

The afternoon shows one of the mode's two limits: some refused changes have no endpoint and require an owner to turn the mode off. The other limit applies even while the mode is on. People can still widen Claude's access through the changes it allows to Claude Tag Bundles, which give Claude access to things such as repositories.